**Three places where the Ory Agent Plugin touches AI agents: a comparison**

Ory's plugin for Claude Code, the Ory Agent Plugin, is described in the Claude plugin marketplace as offering authentication, authorization and audit for every tool call, alongside scaffolding skills and a local Ory instance. Three of its parts relate to agents and their tool calls, each in a different setting.

| Part | Setting | What it does |
|---|---|---|
| Hooks | Claude Code session events | Run at session, permission and tool-call events |
| ory-build-agent | An agent the user builds | Adds `@ory/argus` to the Claude Agent SDK |
| ory-e2b-sandbox | An E2B (e2b.dev) sandbox | Scaffolds a template with @ory/claude-code preinstalled |

The hooks are components triggered by events. SessionStart fires when a session begins and SessionEnd when it finishes. PermissionRequest fires when Claude asks for permission. PreToolUse precedes a tool call, PostToolUse follows one, and PostToolUseFailure follows a call that failed.

The ory-build-agent skill is for people writing their own agent. By dropping `@ory/argus` directly into the Claude Agent SDK, they get an agent that authenticates the user, checks every tool call against Ory Permissions for authorization, and records structured activity.

The ory-e2b-sandbox skill works at the level of the environment. Its template boots with @ory/claude-code already installed, so every Claude, Codex, Gemini, OpenClaw or OpenCode session running inside the sandbox is gated by Ory auth. Note the two package names: `@ory/argus` belongs with the custom agent, and @ory/claude-code belongs with the sandbox template.